Before adding a drafting plugin to Claude, a law firm's IT administrator wants an exact list of the actions it makes available, so that she can describe them to the lawyers who will use it.

The Smarter Drafter MCP connects Claude to a firm's Smarter Drafter document automation engine, and its Claude marketplace listing names six tools, which are the operations that Claude can call:

- `create_submission`
- `get_fields_by_form`
- `get_submission_generated_documents_url`
- `search_forms`
- `submit_submission`
- `update_submission_answer`

Alongside the list, the administrator can give the lawyers the workflow that Smarter Drafter describes. Claude identifies the right automation from the user's account, retrieves the full field schema, and asks only the required questions. The answers flow into Smarter Drafter's assembly engine, and the finished document is returned in the conversation as PDF, DOCX, or EML.